Two editions of a crossword-publishing tool are going live, one hosted on Google Cloud and one on AWS. Each has a self-hosted Claude Managed Agents server, and the developer wants each server to keep its agents' stored secrets (vault credentials) in that cloud's secret service instead of in its database.

Each settings file gets a `secret_store` block. For Google Cloud Secret Manager:

```yaml
secret_store:
  type: gcp_secret_manager
  project: my-project
  prefix: cma-server-prod--
```

The `project` value must be the project ID, not the project number. For AWS Secrets Manager:

```yaml
secret_store:
  type: aws_secrets_manager
  region: us-east-1
  prefix: cma-server/prod/
```

Neither block has a login setting, because the server authenticates to both clouds as it does for inference. Settle `project`, `region`, and `prefix` up front. Changing any of them hides the previously written secrets from the server until the old values come back.